**Q: Our provider usage went up when people used Claude Desktop's built-in browser, and some clicks get refused even though nobody picked Auto mode. Are those related?**

They can be. Claude Desktop v6.28899.2 (2026-11-19) changed the built-in browser (`builtinBrowserEnabled`) in third-party deployments where Auto mode is available. Each click and each drag went to Auto mode's safety check, and this happened in every permission mode, not only in Auto mode.

Your provider ran each of those checks, which added usage. A click was refused if the check gave no verdict, which can explain the refusals that people are seeing.